Kenji's data team requires two people on pipeline code, but he wants three for very large changes and one for tiny ones, all in a single rule. In Claude Approvals, the `override` list of a rule in `.claude/approvals.yml` does this:

```yaml
# under rules
  - purpose: "Review scales with size."
    paths: ["pipelines/**"]
    verdict: { claude: comments, seats: 2 }
    override:
      - { if: "pr/files_changed > 50", verdict: { seats: 3 } }
      - { if: "pr/diff_lines <= 20", verdict: { seats: 1 } }
```

An override changes the rule's verdict while its own required `if` is true. Approvals reads the list from the top, and the first true override applies.

Each override needs at least one of `verdict`, `reuse`, or `findings`. Each field written in `verdict` replaces the rule's, so `claude: comments` stays here, and `seats` is replaced as a whole. `reuse` and `findings` replace the rule's whole value. `purpose` and `use` are optional, and `use` can copy `verdict` and `findings`.